**How many pages do I have to walk to list a Claude Tag Bundle's repos?**

*I'm writing a sync job. What's the cursor parameter for a Bundle's repositories?*

There isn't one. In the Claude Tag API (beta, for Claude Enterprise organizations only), Get Bundle Repositories returns both of the Bundle's lists in one response, with no pagination. The write access list is `repositories`, and the read-only list is `read_only_repositories`.

Two details matter when you compare the response with your own data. First, each list comes back sorted by Unicode code point, with letter case ignored. Second, a repository that has write access shows up only in `repositories`, so don't expect to find it repeated under `read_only_repositories`.